Shell history from install day shows five export lines, two of them commented out. A developer at a film-festival organizer, about to replace the secret for the link between Claude and the screening-schedule server, asks which lines she can reuse.

For a Docker Compose deployment of MCP tunnels for Claude Platform (research preview) with programmatic access, the setup component needs these variables before it is re-run to rotate the tunnel token:

```bash
export ANTHROPIC_FEDERATION_RULE_ID=fdrl_...
export ANTHROPIC_ORGANIZATION_ID=00000000-0000-0000-0000-000000000000
export ANTHROPIC_IDENTITY_TOKEN=...
# export TUNNEL_ID=tnl_...
# export ANTHROPIC_WORKSPACE_ID=wrkspc_...
```

The federation rule ID and organization ID are always exported. `ANTHROPIC_IDENTITY_TOKEN`, the OIDC JWT for Workload Identity Federation, cannot be copied from history: it will have expired since install and must be minted again. `TUNNEL_ID` belongs only if it was set during install. `ANTHROPIC_WORKSPACE_ID` is needed if the federation rule is workspace-scoped. With `--token-version` incremented in `docker-compose.yaml`, she then runs `docker compose run --rm setup`.